# Timeline: scripted and remote use of Claude Code, 2.1.80 to 2.1.83

**2.1.80.** Claude Code added `--channels` as a research preview, allowing MCP servers to push messages into a session.

**2.1.81.** Several changes arrived together.

- The `--bare` flag was added for scripted `-p` calls. It skips hooks, LSP, plugin sync and skill directory walks, and it fully disables auto-memory. OAuth and keychain auth are disabled, so it requires `ANTHROPIC_API_KEY` or an `apiKeyHelper` supplied via `--settings`.
- `--channels` gained a permission relay. Channel servers that declare the permission capability can forward tool approval prompts to the user's phone.
- MCP OAuth was updated to support Client ID Metadata Document (CIMD / SEP-991) for servers without Dynamic Client Registration.
- Plan mode began hiding the "clear context" option by default. This setting restores it:

```json
"showClearContextOnPlanAccept": true
```

**2.1.83.** The later release refined two of those features and changed how failed streams are handled.

- `--bare -p`, the SDK pattern, became about 14% faster to the API request.
- `AskUserQuestion` and the plan-mode tools were disabled whenever `--channels` is active.
- The non-streaming fallback, used when streaming fails, had its token cap raised from 21k to 64k and its local timeout raised from 120s to 300s, so that fallback requests are less likely to be truncated.
- The `CLAUDE_CODE_DISABLE_NONSTREAMING_FALLBACK` environment variable was added to disable that fallback.